`forceLoginMethod` and `forceLoginGatewayUrl` are the two managed settings to have removed when a machine shouldn't require the Cloud gateway sign-in for Claude Code. They belong to the administrator policy that makes sessions sign in through the Claude apps gateway. A user who believes the requirement is a mistake on their machine should ask the administrator who manages that machine to delete both keys from its managed settings.